**Required fields on known plugin source types**

A `github` plugin source in a Claude Code `marketplace.json` needs a `repo` field, and leaving it out makes `claude plugin validate` fail with `Invalid input` on the entry's `source`. The rule extends to every known source type: when a required field is absent, or present with the wrong type of value, the object no longer matches its type. A plugin source is the part of a marketplace entry that says where Claude Code fetches the plugin.